**Passing function objects as Claude tools in Python**

A `tools` list can name Python functions directly, with no `input_schema` dicts, when the functions carry the `@beta_tool` decorator and the SDK runs the loop. The remaining arguments match an ordinary request: a model, a token limit and the opening messages.

```python
final_message = client.beta.messages.tool_runner(
    model="claude-opus-5-6",
    max_tokens=1024,
    tools=[list_calendar_events],
    messages=[{"role": "user", "content": "List my meetings for 2026-03-30."}],
).until_done()
```

This call is the tool runner of the Anthropic Python SDK, found in the beta namespace, and `.until_done()` is what yields the last message after the loop finishes.